# Decision Guide: Method, Version or Packaging Problem in the Zoom Meeting SDK for Unreal

Zoom's partner-built plugin for Claude, published in the GitHub repository `anthropics/knowledge-work-plugins`, includes the guide "Unreal Common Issues" at `partner-built/zoom-plugin/skills/meeting-sdk/unreal/troubleshooting/common-issues.md`. It treats four kinds of trouble with the Zoom Meeting SDK on Unreal: a wrapper method mismatch, join/start behavior that does not match expectations, version mismatches, and packaging contradictions. The questions below help choose among three of them and give the checks that the guide attaches to each.

**Does a method fail to match what you expected from the wrapper?** This is a wrapper method mismatch. Find out whether the C++ wrapper, the Blueprint wrapper, or both offer the method. If you work with Blueprint nodes, validate any node signatures that were renamed or modified.

**Do you suspect that versions are out of step?** The guide files this under version mismatch issues and gives two checks. Confirm that your Unreal engine version is compatible with the package. Also verify that the wrapper package version and the docs you are reading belong to the same release family.

**Do the changelog or reference links look inconsistent?** The guide calls this a packaging contradiction. In that situation it names three things to trust together: runtime behavior, validated wrapper docs, and a controlled test matrix.

The fourth area, meeting join and start behavior, has its own entry in the same guide and is not covered by these three questions.